**One list of details for both stages of meta-summarization (Python)**

*Beginner here. I tell Claude which details to pull from each piece of a long sublease. Once those piece summaries exist, do I need a second, different list for the step that combines them, or none at all?*

Reuse the same list. In Anthropic's Python example of meta-summarization (summarize chunks, then merge the summaries), `details_to_extract` is a list of strings that appears at both stages. First it goes to `summarize_document()`, the function that asks Claude to summarize one piece of text, for each 20,000-character chunk that `chunk_text()` returns:

```python
chunk_summaries = [
    summarize_document(
        chunk, details_to_extract, model=model, max_tokens=max_tokens
    )
    for chunk in chunk_text(text)
]
```

Then it is joined with newlines and placed in the final prompt:

```python
details_to_extract_str = "\n".join(details_to_extract)

final_summary_prompt = f"""...
Focus on these key aspects:
{details_to_extract_str}
..."""
```